# Workflows that repeat until a stop condition

Some engineering tasks have no known number of steps. Claude Code handles them with dynamic workflows: JavaScript scripts that orchestrate subagents and hold the loop themselves. The feature is available on all paid plans (on Pro, after turning it on from the Dynamic workflows row in `/config`), with Anthropic API access, and on Amazon Bedrock, Google Cloud's Agent Platform, and Microsoft Foundry.

The developer does not write the script. A prompt, for example one beginning "use a workflow to", asks Claude to write it and run it. This suits work that is larger than one agent can hold in context, or work in which the same step applies to many items.

## Fixing toward a passing check

The first looping shape has a target. The workflow runs a checker, repairs what failed, and runs the checker again. It has two exits: the check passes, or progress stops.

```text
use a workflow to run tsc --noEmit and keep fixing the reported errors until the type check passes or two rounds in a row make no progress
```

## Searching until the list stops growing

The second shape collects problems instead of fixing them. The workflow searches in rounds and ends when new rounds turn up nothing new. Flaky tests, meaning tests that fail intermittently, are a typical subject:

```text
use a workflow to find flaky tests in this repo: run the suite repeatedly, record which tests fail intermittently, and stop once two rounds in a row find nothing new
```

Both prompts state the stopping rule in words. In the type-check prompt, "two rounds in a row" measures a lack of progress on errors. In the flaky-test prompt, it measures a lack of new discoveries.